**Q: I'm about to ask Claude for a quarterly tax estimate through Anthropic's Small Business plugin, and I like knowing what's coming. How is the write-up laid out?**

A: The plugin's tax-season-organizer skill gives the quarterly estimated tax summary eight sections, in a fixed order:

1. Header
2. YTD (year-to-date) snapshot
3. Self-employment tax
4. Federal income tax estimate
5. Total estimated annual liability
6. Quarterly payment
7. Safe harbor note
8. Assumptions

The document starts from profit so far this year, works out the two taxes, adds them together, and then states the payment due. The safe harbor reminder and the list of assumptions come last. The summary is marked for review by your accountant.